**From separate result lists to the top-k documents**

After this Python line runs, a hybrid search holds one result list per index:

```python
all_results = [index.search(query_text, k) for index in self._indexes]
```

Four steps reduce those lists to one. Each document's ranks across the lists are recorded in `doc_ranks`. A combined Reciprocal Rank Fusion score, computed from those ranks, comes from `calc_rrf_score`. Only documents with a score above 0 are retained. The top-k of them are returned in order of combined score. Together these steps are the merge logic of the `Retriever` class's `search()` method, which Claude Academy's course on Claude with Google Cloud's Vertex AI uses for retrieval-augmented generation (RAG).